A sales operations analyst types requests the way she talks to coworkers, full of first names and three-letter abbreviations, and wants Claude to work out what she means before doing anything. The memory-management skill in Anthropic's productivity plugin (GitHub repository anthropics/knowledge-work-plugins) covers this. It tells Claude to always decode shorthand before acting on a request, through four steps taken in order. Claude first checks `CLAUDE.md`, the short working-memory file that the skill calls the hot cache, which is meant to cover 90% of cases. A term missing there is looked up in `memory/glossary.md`, the full glossary. The folders `memory/people/` and `memory/projects/` come third, when rich detail is needed. The last step is to ask her what the term means, so that Claude can learn it.